While fifth graders annotate quietly, their co-teacher circulates without being sure what she should be watching for. The "Lesson sequence" part of an ELA plan from Anthropic's `k12-lesson-plan-creation` skill lays out the phases for the grade band and tells her what to notice.

Every phase where students work, whether reading, word work, writing or sorting, gets 3 or more look-fors. Each look-for names three things: the specific student behavior, why it matters for the standard, and what to do. During the annotation phase, she would have at least three behaviors to check and an action for each. Discussion phases carry their own requirement: every one gets specific text-dependent prompts, not generic ones, so the questions she asks afterward are written for that particular text.